# Routing guide: matching Claude Enterprise requests to the right API

An internal platform team receives requests in plain language. This guide maps five of them to capabilities released on December 9 and 10, 2026.

**"Add a new value to one of our tag keys and apply it to a project."** Use the Admin API. Project tags classify a Claude Enterprise organization's usage and cost, and on December 10, 2026 the Admin API gained beta support for listing tag keys, adding values to a key's list and setting tags on claude.ai projects.

**"Show cost per project."** Use the Usage and Cost Analytics API, which on December 10, 2026 added breakdowns by claude.ai project and project tag. That beta was for Claude Enterprise organizations with access to project tags.

**"Our office network changed."** Use the Admin API, which from December 9, 2026 could read and replace the IP allowlist in beta. Claude Console organizations got the same capability.

**"List our connectors and connector requests."** Use the Admin API's Connectors API, in beta for Claude Enterprise organizations. As of December 9, 2026, a Compliance Access Key with the `read:compliance_org_data` scope could read both. To see the approvals, denials and blocks made by Enterprise Admin API keys, look in the Compliance API's Activity Feed.

**"Which sensitivity label does this uploaded file carry?"** Use the Compliance API. Microsoft Purview sensitivity labels (MIP labels) entered beta for Claude Enterprise organizations on December 9, 2026. The Activity Feed shows them for uploads to a chat or project, and the file metadata and chat messages endpoints can return them for files in chats.

Security center, unlike these five, was no longer a beta: it left beta for Claude Enterprise organizations on December 9, 2026.